**Q: I kicked off a directory resync and saw a "started" event. How do I learn whether it worked, and which events cover directory sync setup?**

A resync starts asynchronously, so `org_directory_resync_started` in the Claude Compliance API tells you only that it began. The outcome has its own types: `org_directory_resync_completed` when the resync completed successfully, and `org_directory_resync_failed` when it failed.

Directory sync itself is tracked by three other types. `org_directory_sync_add_initiated` records that setup was initiated, `org_directory_sync_activated` that sync was activated, and `org_directory_sync_deleted` that it was deleted. Watch the spelling when you filter `GET /v1/compliance/activities` with `activity_types[]`, because one family uses `resync` and the other uses `sync`.